`user:read:settings` is the granular OAuth scope for reading a Zoom user's settings, and `user:update:settings` is the one for changing them. Each is listed unsuffixed, with `:admin` and with `:master` in the scopes reference of the partner-built Zoom plugin for Claude (anthropics/knowledge-work-plugins). The endpoint "Get meeting summary templates" has no scope of its own and reuses `user:read:settings` and `user:read:settings:admin`.